# Handover Letter: The Thesis-Writing Assistant on the Claude API

Dear Priya,

You are inheriting an assistant whose sessions run for hours. Two kinds of pause generated complaints, and here is what you need to know about each.

The first comes from compaction. As a conversation grows, compaction replaces older turns with a summary that the model writes on the server. That summary has to be generated, which takes time, so what mostly matters is which turn waits for it. With a token threshold as the trigger, the request that crosses the line writes the summary before answering, and the student sees a stall in the middle of a chapter. Where an on-demand form of compaction is offered, send it as a separate background request while the context still has room. It returns the summary, and no turn waits.

After any compaction change, rerun the recall cases in our eval. The model is then reading a summary instead of the original turns, so confirm that it still knows, for instance, which citation style the student picked in the first hour. If you consider adding message threads (the `thread` field), check first whether they exclude compaction. Where they do, measure the two as alternatives.

The second pause comes from our bibliography checker, a slow custom tool. Async tools address this: the application answers the tool call right away, and Claude keeps working, perhaps on the next paragraph, while the checker runs.

I have left no target figures, because the seconds depend on the model, the workload, traffic load, time of day and the network. Measure on real sessions.

Best,
Tomás